**Certificates** is the part of an MCP tunnel's page in claude.ai where an Owner checks for room during a Claude Enterprise tunnel ID correction. The check matters when setup created the install's certificate authority (CA), because that CA has to fit under the tunnel maximums on the correct tunnel. If two other CAs there aren't revoked, an unused certificate on that tunnel is revoked first. The Owner is then asked for a setup token on the correct tunnel.